**Selecting an organization and approving isn't everything before launch**

Someone linking a Claude organization to an app that hasn't gone live has one more thing to do than pick the organization and approve. That person must also set a spend cap for the app. The requirement holds in Linked billing (Claude Platform OAuth, beta) until the app is live, so expect it when you try the flow with a test customer, a second Claude organization of your own.